**Decision guide: does the Augment Code remote agents webinar match what you want to learn?**

Augment Code and Anthropic offer an on-demand webinar titled "Scaling development with remote agents: Best practices and deep dive with Augment Code." It is billed as a technical deep dive into the way remote agents, meaning AI agents running in the cloud, are transforming software development. The stated topics suit several kinds of viewer.

*If you write code yourself and want to direct agents instead.* The webinar addresses the shift from individual contributor to supervisor of AI engineering teams. It describes that role as managing dozens of cloud-based agents, and it includes best practices for handling 10+ AI agents at the same time.

*If you want to know how such systems are built.* A topic called "Technical architecture insights" gives a behind-the-scenes look at the infrastructure and the technical challenges of building remote agents at scale.

*If you want material to apply in your own work.* The webinar shows actual prompts, techniques and workflows. According to its description, these work in production environments and are "not toy examples."

*If your question is about business value.* Under the heading "Economic unlock strategies," the webinar covers parallel agent execution, in which multiple agents work at once, and the business impact of adopting remote agents.

Because the session is on demand, it does not require attending at a scheduled time.